**`ContextUsageResponse` (Python Agent SDK)**

`ContextUsageResponse` is the return type of `ClaudeSDKClient.get_context_usage()` in the Python Agent SDK. The response includes the payload that Claude Code renders when someone runs the `/context` command in an interactive session. It therefore holds more than token counts: display fields such as `color` and `gridRows` are there too, and Claude Code uses them to draw the `/context` usage grid.

```python
# usage is the ContextUsageResponse from ClaudeSDKClient.get_context_usage()
print(usage["totalTokens"])  # token count
print(usage["gridRows"])     # display data for the usage grid
```